Priya runs product for a tutoring startup. Her designers want lessons on Android phones to appear inside the company's own screens, with their own layout for tutor and student, and they do not want the standard look of a Zoom meeting. She needs to know which Zoom guidance fits before her developer starts.

The Zoom plugin, a partner-built Claude plugin in Anthropic's knowledge-work-plugins GitHub repository, includes a platform skill for this case: the Android Video SDK skill. Its stated purpose is building a fully custom Android video session UI, and it specifies that this is not the Zoom Meeting UI. That distinction matches Priya's requirement, since her team wants to design every part of the lesson screen itself. Her developer can find the overview at `partner-built/zoom-plugin/skills/video-sdk/android/android.md` in that repository.